Incoming transcription text, a shift in recording state and a newly received chat message each reach a Zoom Video SDK for Web application through a dedicated client event. Transcription text comes with `caption-message`, whose `done` field is false for an interim result and true for a final one. Recording state comes with `recording-change`, and chat messages come with `chat-on-message`. The event-handling guide in the partner-built Zoom plugin of Anthropic's knowledge-work-plugins repository documents all three.

```javascript
client.on('caption-message', (payload) => {
  const { text, displayName, done, userId } = payload;
});
```